Model IDs for Claude Mythos 5.1, which only organizations verified through Anthropic's verification programs can use, come in three forms across six platforms:

| Platform | Model ID |
| :---- | :---- |
| Claude API | `claude-mythos-5-1` |
| Microsoft Foundry | `claude-mythos-5-1` |
| Claude Models on Google Cloud (Google managed) | `claude-mythos-5-1` |
| Claude Models on Google Cloud (Anthropic managed) | `claude-mythos-5-1` |
| Amazon Bedrock | `anthropic.claude-mythos-5-1` |
| Amazon Bedrock (bedrock-runtime) | `global.anthropic.claude-mythos-5-1` |

Only the two Amazon entries carry a prefix.